The event handler in a sports-recap generator seems to process things out of sequence: a summary shows up before the statistics it relies on. Its developer needs to know whether the server sent them that way or the client shuffled them.

Since the app uses Claude Managed Agents, a beta on the Claude API and Claude Platform on AWS, the Claude Console's session viewer (Developers and Admins only) provides the reference order. In its Inspector side panel, the Events tab lists every raw event on the current thread in the order the server sent it, and selecting an event reveals its JSON. There is also a Deltas view of a message's event deltas, but only for a message that streamed while the page was open. To get it, keep the viewer open during a fresh run.